**Spend limits in Claude Tag**

Spend limits for Claude Tag, the Claude app in Slack, apply at two levels: the organization and the channel. There is no per-user cap on channel work, so an admin can't limit what one member spends in channels. One-to-one DMs follow a different rule. When the member has connected a Claude account, their one-to-one DM usage bills to their own seat and follows the seat's usual limits.